A laundromat chain's app tells customers which branch has free machines. The developer wants Claude to check every branch in one script and is deciding between two Haiku models. The test so far has been whether the model takes the `code_execution_20260120` tool version.

That test is not enough for programmatic tool calling, the Claude Platform feature in which Claude's code calls a developer's tools from a code execution container. The feature requires tool version `code_execution_20260120` or later, but accepting the version doesn't imply support. Claude Haiku 4.5 accepts `code_execution_20260120` and later versions, yet it lacks programmatic tool calling. The model `claude-haiku-5-5` does support it.

For the laundromat app, `claude-haiku-5-5` is the Haiku model that fits. The reliable check for any model is its `capabilities.code_execution.supported` value in the Models API, read before a request is sent.